Tomasz organizes a small regional trade fair and would like help beyond reading: replies sent to exhibitors, planning calls scheduled, incoming mail sorted. His worry is a message going out before he has checked it. The Titan Email plugin, whose Titan MCP integration connects Claude to a Titan business email account, lets Claude make changes. Claude can send and reply to email, create calendar events with invites, create and complete tasks, create folders and labels, set up mail filter rules, and apply labels to messages. The plugin's Claude marketplace listing singles out two of these for caution: "Sending email and creating events notify other people, so review these before approving them." Tomasz therefore reads each outgoing email and each new event before he approves it. Availability depends on his Titan plan, which varies by provider.